Some Messages API requests redeem a fallback credit, and such a request sent from sandbox code can fail with 400 even under a key from the session's own organization. Requests that add a file to a session or rotate a repository's token meet the same result, and all three return 400 or 403 if the key is owned by another organization. This is how `limited` cloud sandboxes in Claude Managed Agents (beta) treat those Claude API calls, with a staged rollout that begins December 14, 2026.